A developer's repair-advice app keeps giving vague answers, and he wants it to sound like someone who knows the local materials. Benjamin Torralbo solved this in MaestrIA, his home repair app from the Built with Opus 4.7 Claude Code hackathon, with one JSON file injected into every diagnosis. Distilled from hours of interviews with his father, a master carpenter in Chiloé, it holds 17 diagnostic rules, 7 native Chilote woods, 16 terms of local trade dialect, 19 benchmark prices and 9 common mistakes of the craft. Without any change to the system prompt, that file lifted his eval, a test scored against a human master's judgment, by seven points, from 74% to 81%. It is how MaestrIA can diagnose "rising damp on alerce wood siding" instead of generic "wood damage."